`cma-server migrate` runs the database migration for a self-hosted Claude Managed Agents server. Use it, and then restart the servers, when risk detection is missing from the console, the startup log has `the database has not applied`, and the deployment is neither Kubernetes nor Docker Compose. Those two platforms rerun the migration differently. On Kubernetes, applying the change runs it. On Docker Compose, run these commands in order:

```bash
docker compose up -d
docker compose restart cma-server
```

Run `docker compose up` only in a terminal with no `ANTHROPIC_`, `CMA_`, `SSL_CERT_`, or proxy variables set.